`srt-proxy`, the standalone HTTP proxy mode of Anthropic's Sandbox Runtime (SRT), has fixed resource limits, including its cap of 256 TLS-terminated tunnels and its 10-second TLS handshake deadline. SRT's full sandbox mode is different for those two values. There, the tunnel cap is set with `network.tlsTerminate.maxTunnels`, and the handshake deadline is set with `handshakeTimeoutMs`.